Exponential backoff has been tried, several attempts have gone by, and the Claude API is still answering with 500 Internal Server Error. What comes next? The listed causes of a 500, a temporary Anthropic service issue and a bug in API processing, both lie on the service side. For a persistent run of these errors, check Anthropic's status page at status.anthropic.com.